An executive assistant imports her data onto a new computer and asks Claude to search her Microsoft 365 calendar, as she did every morning on the old one. Her past chats are all there, but the connection to her calendar is not.

This is expected in Claude Desktop connected to Claude for Government. The optional move to a new computer, done by exporting a zip file and importing it, leaves some data behind. Examples are sign-ins, connectors, and folders you added to a project or task. A connector lets Claude reach another service.

To connect on the new computer, she opens Plugins in the sidebar (called Customize in earlier versions). If her organization has set up Microsoft 365, she selects the button next to it and signs in with her Microsoft work account.